**Reproducing a Claude Code crash outside the editor or SDK**

Running `claude` directly in a terminal, in the same project, usually brings back a failure that an IDE extension or Agent SDK application reported only as an exit code, this time with the real error text. `claude doctor` adds a check of the installation and configuration. Agent SDK developers should also wrap their message loop in error handling, and VS Code users can open **Show logs** (called **View output logs** in extensions older than v2.1.334). These steps address `Claude Code process exited with code N`.